**Q: I'm wiring up full create, read, update and delete for Zoom Information Barrier policies. What's the scope set?**

Five scope names cover the Information Barrier policy endpoints, as listed in the granular OAuth scopes reference of the partner-built Zoom plugin in Anthropic's knowledge-work-plugins repository. Creating a policy uses `information_barrier:write:policy`. Reading is split in two: `information_barrier:read:policy` gets one policy by ID, and `information_barrier:read:list_policies` lists policies. Updating a policy uses `information_barrier:update:policy`, and removing one uses `information_barrier:delete:policy`. These endpoints sit under the Zoom Account heading, and each scope is listed with an `:admin` suffix and a `:master` suffix, as in `information_barrier:write:policy:admin` and `information_barrier:write:policy:master`.